**Worked example: showing a Claude chat to a teammate**

Priya uses Claude on a Team plan, and the same steps hold on Enterprise. She owns a private project for onboarding materials and wants Tomás to review a checklist that came out of one of her chats.

She begins by clicking "Share" to the right of the project name, entering Tomás's email address, and selecting a permission level. For a longer list of colleagues, she could have pasted all their addresses into the "Add people or groups" field. Tomás now has the project and its knowledge base, but not Priya's chats, which stay private until she chooses to share them.

A public project would behave the same way on this point. In an organization with public projects enabled, any member can find such a project by browsing or searching the Team tab under Projects and start a chat in it, yet each person's chats remain closed to others unless shared manually.

So Priya shares the chat itself. She clicks "Share" in the chat's upper right corner, then "Share" in the pop-up, and receives a shareable link. The link leads to a snapshot holding every message sent before that moment, artifacts included.

She keeps working and revises the checklist. Those later messages are private by default, so Tomás does not see them. To add them, she opens the "Share" menu and clicks "Update" next to "New messages since last shared."

After the review, she opens the "Share" menu again, clicks the visibility dropdown, and switches from "Shared" to "Private," which disables the direct link.